**Q: I'm making a status light for an agent built on the TypeScript Agent SDK. How can I tell "busy" from "waiting on me"? I figured `idle` covers any time it needs the user.**

`idle` covers only one kind of waiting. The `state` field of a `session_state_changed` message (`SDKSessionStateChangedMessage`) takes one of three values:

- `running`: the session is working.
- `idle`: Claude Code is waiting for your next prompt.
- `requires_action`: the session is blocked on an answer to a request it sent your host, such as a permission prompt.

A session stuck on a permission prompt therefore reports `requires_action`, and your light needs a third color for it. These messages arrive only when `CLAUDE_CODE_EMIT_SESSION_STATE_EVENTS=1` is set, and the same state can be reported more than once.